A church-bulletin writing service plans to keep a separate Claude client and credential for every congregation, just so that usage can be told apart. Some congregations pay their own way, and the service covers the rest.

Linked billing on Claude Platform (beta) handles this with one sending identity. Every request for a customer goes out as the app's operator service account, with the customer's user profile ID in the `anthropic-user-profile-id` header. A user profile is the record that the app creates for each customer. The header makes the request count in that profile's usage, whoever pays.

The SDK sends the header from its user profile parameter, `user_profile_id` in Python:

```python
client = anthropic.Anthropic()

message = client.messages.create(
    model="claude-opus-5-6",
    max_tokens=1024,
    messages=[{"role": "user", "content": "Draft this week's bulletin intro"}],
    user_profile_id="uprof_01HV9Z",
)
```

With no `billing_policy`, the service pays for this request. An organization that Anthropic has limited to billing customers would have it refused.